**datarobot-app-framework-cicd**

`datarobot-app-framework-cicd` is a skill in DataRobot Agent Skills, a plugin listed in the Claude marketplace. It offers guidance for setting up CI/CD (continuous integration and continuous delivery or deployment) pipelines for DataRobot application templates. The tools it names are GitLab, GitHub Actions, and Pulumi, with Pulumi used for infrastructure as code. Its description says to use it when setting up CI/CD pipelines.